Claude on Google Cloud was BrainLogic's choice for Zapia, its AI assistant for Latin American consumers on messaging apps like WhatsApp. Anthropic's case study gives the reasons in two parts. Claude contributed multilingual support and advanced reasoning capabilities, and Google Cloud contributed scalability, flexibility and reliability. The case study presents that combination as what suited BrainLogic's AI-driven platform, and it does not name a Claude model version for this claim.